Developers who run Claude Code through their organization's LLM gateway, a proxy to the model provider, can have the gateway's models appear as choices when they run `/model`. One variable with the value `1` turns this on, and it can be set in either of two places. A saved setting lives in `~/.claude/settings.json`:

```json
{"env": {"CLAUDE_CODE_ENABLE_GATEWAY_MODEL_DISCOVERY": "1"}}
```

The other route is the shell, where the setting is `CLAUDE_CODE_ENABLE_GATEWAY_MODEL_DISCOVERY=1`.